A support engineer named Wen has a help desk assistant that looks up relevant manual passages and hands them to Claude with each question. The search step finds plenty of useful material, yet only part of it fits into the request.

This design is retrieval augmented generation (RAG), and its limit here is the context window, the amount of text a model can take in at once. According to the evaluation in the Claude Cookbook RAG guide, published July 2, 2024, the size of the context window directly determines how much retrieved information can be used. Larger context windows allow better use of that information and lead to better performance.

Wen should compare the volume of retrieved passages with the context window of the Claude model in use. A model with a larger window lets more of those passages reach Claude.